One list can serve as both the to-do list and the final check when a project moves to version 1.x of the `anthropic` Python SDK from 0.x. It comes from searching the code for known signal strings, such as `output_format` or `completions.create`, while skipping vendored code, build output, virtualenvs and the `.git` directory. The developer works through the matches, then repeats every search after the edits to confirm the result. This list is the call-site inventory, and a literal search with `rg -n -F` is one way to produce it.